At 11 a.m., a drive-through ordering kiosk drops a new instruction into any open conversation: breakfast is over. Its developer, testing Claude through the OpenAI Python SDK, wonders where that late instruction lands.

```python
messages=[
    {"role": "system", "content": "You take food orders."},
    {"role": "user", "content": "One egg sandwich."},
    {"role": "developer", "content": "Breakfast has ended."},
]
```

Most OpenAI SDK inputs map directly to Claude API parameters, but these prompts are a distinct exception. Anthropic's OpenAI SDK compatibility layer collects all `system` and `developer` messages regardless of position, a step called hoisting. It concatenates them with a single newline (`\n`) between them and supplies the string as the top-level `system` field, ahead of every message. Here Claude receives `"You take food orders.\nBreakfast has ended."` up front. To add instructions partway through a chat, use mid-conversation system messages in the native Claude API.